# Code review: a team's Claude Code setup, checked against 2.1.327

The setup under review predates Claude Code 2.1.327 (November 17, 2026). It launches a background worktree session and carries two allow rules for use in auto mode, the permission mode in which a safety check decides on actions.

```bash
claude --worktree --bg --add-dir ..
```

```
Bash(pnpm dlx *)
/usr/bin/npm run:*
```

**Comment 1, the launch line.** The `..` points above the launch folder. For some `--worktree` starts of this shape, 2.1.327 gave the Bash sandbox and the `--bg` session only the worktree, so do not assume that the parent is reachable. A relative `--add-dir` beside the launch folder is a separate case: the release gave the Bash sandbox that folder rather than one beside the worktree.

**Comment 2, the allow rules.** Neither rule pre-approves commands in auto mode any longer. The first can run any package, and the second is a path form of a rule that auto mode already ignored. The release extended ignoring to more rules like these, version forms included, and left the commands to the safety check.

**Comment 3, large values.** The team has Claude pass a whole generated report through a shell variable. Bash commands whose variables expand to very long text were changed to be denied. The denial message suggests shorter values or a file, and a file suits the report.

**Comment 4, `.mcp.json`.** The repository's file lists servers at the top level and lacks an `mcpServers` key. Against such a file, `claude mcp add --scope project` was changed to stop instead of overwriting it, so the onboarding step that runs it will stop there.